**I administer Claude Desktop for an agency on Claude for Government, and I've run out of ideas on one problem. Is there something I can hand to Anthropic so they can look at it?**

Yes. Run Claude Desktop's diagnostic report on the affected device. It produces a bundle that you can send to your Anthropic representative for troubleshooting. Review the bundle before you send it. You can also read the app's own log, `main.log`, for clues while you investigate. On macOS it is at `~/Library/Logs/Claude-3p/main.log`, on Windows at `%LOCALAPPDATA%\Claude-3p\logs\main.log`, and on a configured Linux device at `~/.config/Claude-3p/logs/main.log`.